**Which release of the TypeScript google-cloud-sdk package added the organization endpoint?**

I remember it being part of the 1.0 launch, but I can't find it in the notes for that version. Am I misremembering?

It came one release earlier. Version 0.2.0 (2026-10-20) of the google-cloud-sdk package in Anthropic's TypeScript SDK added the organization endpoint, and in the same change the package started using the v1 endpoints. Version 1.0.0 followed on 2026-10-21 and was about something else: support for API version 2026-10-21, which was marked as a breaking change. So the move to v1 endpoints and the organization endpoint both date from 0.2.0.